**Q: What goes in a Claude Approvals classifier's `def.yml`? A quick key-by-key rundown, please.**

`def.yml` defines a custom classifier, a question about a pull request that a Claude model answers. It's saved in `.claude/classifiers/<name>/`, and each key does one job:

- `version`: the format's version, `1`.
- `description`: one line that says what the classifier asks.
- `model`: the Claude model that answers. For example, `opus` selects an Opus model.
- `prompt`: the question itself.
- `outputs`: the answers that the model picks from.

Beyond those five, a definition can also set `inputs`, `tools`, and `budget`. Claude Approvals is in public beta for organizations on Team and Enterprise plans.